# Changes that take several applies in the Anthropic Terraform provider

Some operations in the Anthropic Terraform provider work only as a sequence of applies. Four cases show the pattern.

The basic one is deletion protection, controlled by the `deletion_protection` argument. A protected resource is destroyed or replaced in stages. The first apply carries only `deletion_protection = false`. The destroy or replacement comes next. After a replacement, a final apply restores `deletion_protection = true`.

Renaming a service account builds on this, because a new name replaces the account. When a federation rule targets the account, add this to its resource block first:

```hcl
lifecycle {
  create_before_destroy = true
}
```

Then turn protection off in an apply of its own, apply the new name, and turn protection on again in a last apply. The lifecycle setting makes Terraform create the new account and update the rule before archiving the old account.

Moving deployments between agents needs two applies if the deployments are to stay unarchived. The first adds the new agent's resource block, points every deployment's `agent` argument at it, changes `version` where that is set, and turns off deletion protection on the old agent. The old agent's block is removed in the second apply, once the first has succeeded.

Encryption keys follow a sequence when the provider block uses the Claude API. The `anthropic_external_key` resource is applied alone, the key is validated, and only then is `external_key_id` set on the `anthropic_workspace`. Claude Platform on AWS differs: you declare the key resource and set `external_key_id`, and the act of attaching checks the key.